**Q: Making people type a code by hand seems clunky. I heard Zoom's device flow can skip the typing. Is that real?**

Yes. The zoom-oauth skill in the Zoom plugin for Claude gives two ways to handle user authorization in the device flow, the OAuth flow for devices without browsers. Both rely on values returned by the device code request. In the first, the app directs the user to `verification_uri` and displays the `user_code` for manual entry. In the second, it directs them to `verification_uri_complete`, where the user code is already prefilled, so nothing has to be typed in. Whichever URL is used, the user then signs in and allows the app.